`outputs` (`Outputs` in C# and Go) is the array on a dream that points to the rebuilt memory store. A dream is a research-preview Claude Managed Agents job that reorganizes an existing store with the help of past sessions. The array's `memory_store` entry references a fully populated store once `status` reaches `completed`. With the Python SDK, this expression selects that entry and reads its ID:

```python
output_store_id = next(
    output.memory_store_id for output in dream.outputs if output.type == "memory_store"
)
```